Code that pulled transport or proxy types out of the `anthropic` package needs a new import after upgrading the Python SDK to 1.x, since those re-exports were removed. The missing names are `Transport` and `ProxiesTypes` at the top level, plus `AsyncTransport` and `ProxiesDict` in `anthropic._types`. Transports are now typed with `httpx2.BaseTransport` or `httpx2.AsyncBaseTransport` from the `httpx` fork `httpx2`, and a proxy is either a URL string or an `httpx2.Proxy`.

```python
from anthropic import Anthropic, DefaultHttpxClient

client = Anthropic(
    http_client=DefaultHttpxClient(proxy="http://proxy.example"),
)
```